**Q: New to the Claude API. I have thousands of prompts and don't need answers right away. If I use batch processing, do I get one big combined response back?**

No, you get a separate result for every request. Claude's batch processing, also called Message Batches, takes many Messages API requests, runs them asynchronously, and returns one result for each request you submitted. Once the batch has ended, you loop over those results. In the Python SDK that looks like this:

```python
client = anthropic.Anthropic()
batch_id = os.environ["MESSAGE_BATCH_ID"]  # ID of a batch that has ended

for entry in client.messages.batches.results(batch_id):
    result = entry.result
```

Each entry carries a `custom_id`, which is how you match the result to the request you sent.